**Which `tool_choice` types work on Claude Fable 5.1 and Claude Mythos 5.1**

At the September 1, 2026 launch of these two models, the four `tool_choice` types split evenly:

| Type | Result on Claude Fable 5.1 and Claude Mythos 5.1 |
|---|---|
| `auto` | Unchanged |
| `none` | Unchanged |
| `any` | Not supported, 400 error |
| `tool` | Not supported, 400 error |

Code that needs tool inputs guaranteed to conform to a schema should use strict tool use or structured outputs on these models.